Ingrid's authorization server lets OAuth clients sign themselves up on the fly, and that is the only way it knows about Claude. Now a customer wants employees connected to her company's Claude connector with no consent screens, and she wonders whether the current registration is enough.

It isn't. Enterprise Managed Auth, available on Claude Team and Enterprise plans, doesn't support Dynamic Client Registration (DCR), the self-registration mechanism she relies on. The connector's authorization server must register Claude in one of two other ways: through a Client ID Metadata Document, or through a client that Anthropic set up for the server's URL. This is a prerequisite, so Ingrid puts one of those two registrations in place before she starts accepting identity assertions, the signed JWTs that Claude exchanges for access tokens.